**Reusing port 465 from another mail client in self-hosted Managed Agents**

A team that copies mail settings from another application might bring port `465` along. On a self-hosted Claude Managed Agents server that number is an error, since it is a port for TLS from the first byte. The log says so directly: `mail.port: 465 is a port for TLS from the first byte`, and the `check-mail` command reports it too. The number to use is `587`. Enter it in the `mail.port` setting, and follow the edit with a server restart.